Most software supply chains are mostly open source, and most open-source projects have no service-level agreement, Anthropic notes in "Zero Trust for AI Agents." The guide advises evaluating dependency health automatically in CI, using signals that include maintainer activity, signed releases, fuzzing coverage and branch protection to find unmaintained packages. The tool it names for this job is OpenSSF Scorecard, to be paired with an AI Bill of Material (AI-BOM) for AI components so that models and code share the same risk signals.